**Q: I assumed you need a paid 10x account to connect Claude to 10x Genomics. Is that right?**

That assumption is mistaken. Any user with a 10x Cloud Analysis account can access the 10x Genomics integration in Claude, and you can create that account for free. You authenticate with it when you install the 10x Genomics desktop extension in the Claude Desktop App. One condition applies on Claude Team and Enterprise plans: if your organization restricts desktop extensions with the Desktop Extension Allowlist, an Organization Owner has to add 10x Genomics to the team.